A museum's digital team builds an audio-guide script generator with Claude and wants its AWS account tied to the museum's Anthropic organization. The task landed on a contractor who is an ordinary member of the museum's Claude Team plan, and nobody has checked whether he is allowed to do it.

Linking a cloud account happens in the Verification Portal, and it requires a role that can link accounts. In the Claude Console, that role is Admin. On a Claude Team or Claude Enterprise plan, it is Owner or Primary Owner. The contractor holds neither, so the museum hands the job to an Owner or the Primary Owner. One more condition applies: the person needs the role in every organization that is linked to theirs in the portal. If the museum has a second organization linked there, the role is required in that one too.